**Q: I assumed "participant completed the study" and "end of study" mean the same thing in the clinical-trial-protocol skill's NIH/FDA template. Do they?**

They don't. The example text for Section 4.4 of the NIH/FDA protocol template, bundled with the clinical-trial-protocol skill in Anthropic's anthropics/healthcare repository, defines them separately. A participant has completed the study after finishing all phases, including the last visit or last scheduled procedure shown in the Schedule of Activities (SoA), Section 1.3. The end of the study is wider in scope: "completion of the last visit or procedure shown in the SoA in the trial globally." One participant can thus be complete while the study continues. This wording is example text, offered as a guide that protocol authors customize as needed.